The Claude API (`api.anthropic.com`) is a covered surface for Access Transparency, the feature that writes an `anthropic_access` event when Anthropic personnel view customer content. Coverage reaches prompts, completions, and data embedded directly in the API inputs. Claude Code traffic sent with an API key is treated as Claude API traffic and is covered on that basis. Two APIs on the same host are left out: the Message Batches API and the Files API. Zero data retention (ZDR) excludes those two as well.